**Decision guide: which review tool around Claude Code's `/code-review` fits the job?**

`/code-review` is a command typed at the Claude Code prompt that hunts for correctness bugs in your branch. Several related tools cover needs that it does not.

| Your need | Use |
| :- | :- |
| Every GitHub pull request in the organization reviewed | Code Review |
| A cloud review started from a script or CI job | `claude ultrareview` |
| Cleanup only, with the fixes applied | `/simplify` |
| Confirmation that a change works | `/verify` |
| Evidence of how well reviews catch bugs | `/eval-builder` |
| A reviewer of your own design | A subagent or a skill |

**Code Review** is easy to confuse with the command because of its name. It is a separate managed service that reviews each pull request on GitHub for your organization, and an Owner or Claude Ship admin turns it on.

**`claude ultrareview`** is a subcommand that runs ultrareview, the deeper review performed in the cloud. It suits automation because it waits until the findings are ready and then writes them to stdout.

**`/simplify`** limits its review to cleanup and applies the fixes itself. **`/verify`** runs your app to check that the change functions.

**`/eval-builder`** answers two questions: which of the repository's past bugs `/code-review` catches, and how an edit to `REVIEW.md`, the file of project rules for reviews, performs before it is merged.

For a reviewer that you design yourself, Claude Code gives two routes: write a reviewer subagent, or write a review skill.